Nobody wrote "check your saved notes first" in the prompt of a spreadsheet-cleanup agent, so its developer is puzzled that the first reply asks to list a folder. The Python request is minimal:

```python
client = anthropic.Anthropic()

message = client.messages.create(
    model="claude-opus-5-6",
    max_tokens=2048,
    messages=[{"role": "user", "content": "Continue cleaning the supplier sheet."}],
    tools=[{"type": "memory_20250818", "name": "memory"}],
)
```

The instruction comes from the Claude API. Whenever the memory tool, which stores files across conversations, appears in `tools`, the API adds a memory protocol to the system prompt automatically. That protocol tells Claude to always `view` its memory directory before doing anything else, to record status, progress and thoughts in memory while working, and to assume that its context window might be reset at any moment, losing unrecorded progress. Developers don't need to send this text. The application still has to run the requested `view` and return a `tool_result`.